**Anthropic Python SDK 1.0.0**

Version 1.0.0 of the Anthropic Python SDK (anthropic-sdk-python) was released on 2026-08-20 and upgraded the client to httpx2. The release was flagged as breaking: alongside the httpx2 upgrade, it made some minor breaking changes. Those changes are detailed in the migration guide kept in the SDK's repository. The previous release was 0.125.0, dated 2026-08-19.